`AADSTS90009` is the Entra error seen when silent refresh for Claude Desktop bootstrap sign-in fails after about 1 hour. Bootstrap sign-in supplies the token that the app sends to the organization's bootstrap server, the HTTPS endpoint returning the user's configuration. The likely cause is that `scopes` in `bootstrapOidc` uses the `api://CLIENT_ID/.default` form. Switch it to the bare-GUID form:

```text
CLIENT_ID/.default
```